`src/graders.ts` holds the declarative grader definitions of Anthropic's Eval-Driven Agent Development workshop, and those definitions form the eval rubric. The harness, `src/eval-runner.ts`, runs every grader on every task. The tasks come from `tasks.json`, which contains the 5 task prompts that make up the test set. Outputs land in `runs/`, organized per task.